Nobody at a wholesale bakery-ordering platform has time for a large monitoring project. The team has four developers, and their manager wants finer figures on Claude Code use than the built-in charts show him.

Claude Platform offers a middle option among three ways of watching Claude Code. The basic Analytics dashboard in the Claude Console has the least detail. The OpenTelemetry integration brings more complexity. The Claude Code Analytics API provides more detail than the dashboard without that complexity, giving programmatic access to daily aggregated usage metrics that can feed a custom dashboard.

It is available on the Claude API and needs Admin API credentials. One request fetches one day:

```bash
curl "https://api.anthropic.com/v1/organizations/usage_report/claude_code?\
starting_at=2025-09-08" \
  -H "anthropic-version: 2026-10-21" \
  -H "x-api-key: $ANTHROPIC_ADMIN_KEY"
```